**Q: My name and the office address are already in my records request to Anthropic. Do I still have to spell out which organization it comes from?**

Yes. Anthropic lists the name of the court, department, authority or agency as its own item in a law enforcement request for records, separate from the law enforcement address and from the name of the contact person handling the matter. Write out the name of the body making the request, whichever of those types it is.

Requests go to Anthropic by email and are open to law enforcement agents who are authorized to gather evidence in connection with an official investigation. Anthropic PBC discloses account records solely in accordance with its Terms of Service and applicable law.